Manual pagination in the Anthropic C# SDK means reading a Claude API list one page at a time and requesting each following page explicitly. The page object offers three members for it: the `Items` property holds the page's results, the `HasNext` method reports whether another page follows, and the `Next` method is awaited to get it.

```csharp
var page = await client.Messages.Batches.List();
while (true)
{
    foreach (var item in page.Items)
    {
        Console.WriteLine(item);
    }
    if (!page.HasNext())
    {
        break;
    }
    page = await page.Next();
}
```